Urgent incidents wait for someone to respond, and new vulnerabilities turn up between scans. For incidents, a script can start a read-only Claude investigation as soon as a metric leaves its normal range; the resulting `intent.md` goes to the service owner or on-call engineer, who picks among fixing now, scheduling and dismissing. For vulnerabilities, regular scans, checked findings and suggested patches awaiting human review come from Claude Security (beta). Anthropic places this arrangement at the Walk level, where people approve, of the Maintain stage in "The path to an AI-native SDLC".